A developer has configured an OAuth app so that people can use their Claude account with a product, whether they sign up from the developer's connector or sign in from the product itself. Is the app now open to everyone with a Claude account? Not yet. Setup for sign-in enables those two entry paths, but general access needs a further action. For Signing in with Claude, in the Claude Platform OAuth beta, that action is to publish the app for review.